**I'm fairly new to Node. I can list the files from my Claude Managed Agents session, but how do I turn one into an actual file on disk?**

It takes three moves with the TypeScript SDK's beta Files API. `client.beta.files.download(f.id)` returns a response object. Its `arrayBuffer()` method yields the bytes, which you wrap in a Node `Buffer`. Then `fs.writeFileSync` saves them.

```typescript
import fs from "fs";

const outDir = `session_files/${session.id}`;
fs.mkdirSync(outDir, { recursive: true });

const resp = await client.beta.files.download(f.id);
const buffer = Buffer.from(await resp.arrayBuffer());
fs.writeFileSync(`${outDir}/${f.id}`, buffer);
```

The variable `f` is one entry from the `data` array returned by `client.beta.files.list`, with `f.downloadable` true. Both `download` and `arrayBuffer` need `await`. The saved path uses `f.id` because `f.filename` is untrusted.